Copying values from WorkOS into the Anthropic application of an Identity Provider (IdP) is how a Claude or Claude Console organization links its IdP to Anthropic for SCIM directory sync. The link has to be established before SCIM is turned on, whereas Invite only and Just-in-time (JIT) provisioning do not need it. To reach the WorkOS setup guide, open User provisioning in the settings and click "Setup SCIM" or "Manage SCIM" beside SCIM directory sync.